Nothing migrates automatically: memory and chats from the retired phone-to-computer beta in Claude Cowork stay where they are until their owner decides to move them. The owner has at least 30 days, counted from when the notice appeared in the feature, to download the data, copy it into a project, or do one and then the other, as far as the plan and any organization restrictions allow. The feature in question is Dispatch, and neither action alters or removes what Dispatch holds.